**Case study: a donor list and a question asked first**

Claude Academy has a tutorial titled "Claude for nonprofits in action: AI policy." Its central figure is a development associate at a nonprofit who has thank-you letters to write. She is careful with donor information, and that care sets the order in which she works.

Her question to Claude is short: "Can I put our donor list into Claude?" She asks it at a point when no tools are connected and the list has not been shared.

Claude's reply in the tutorial comes from a specific document, the organization's own AI use policy. Claude checks that policy and reports to her what it says. The same approach covers both of the actions she is weighing, which are connecting tools and sharing donor information.

Only after hearing what the policy says does the associate act. She connects the tools and gives Claude the list.

| Stage | Who acts | What happens |
|---|---|---|
| Question | Development associate | Asks whether the donor list can go into Claude |
| Check | Claude | Consults the organization's AI use policy |
| Report | Claude | Tells her what the policy says |
| Action | Development associate | Connects the tools and shares the donor list |

The table shows how the work is divided in this scenario. Claude supplies the content of the policy, and the associate is the one who connects the tools and shares the data.